**Worked example: estimating tokens for a 40-page PDF sent to Claude**

A developer plans to send a 40-page report to `claude-opus-5-6` through the Claude Messages API and wants a rough input size first.

The estimate has two parts because of how the API prepares a PDF. Each page becomes an image, each page's text is extracted and paired with that image, and Claude receives both. The token total thus grows with the page count and with the amount of extracted text.

**Text tokens.** A page typically takes 1,500–3,000 tokens, depending on content density. For 40 pages, that is 40 × 1,500 = 60,000 at the low end and 40 × 3,000 = 120,000 at the high end.

**Image tokens.** A page image costs 1,568 visual tokens at most. The cap applies to all Claude models, because page images are fitted within the Standard resolution tier's limits. Forty pages use up to 40 × 1,568 = 62,720 visual tokens.

**Combined.** With images at their cap, the report comes to 122,720 tokens at the low text figure and 182,720 at the high one. The text range is typical rather than guaranteed, and the image figure is a maximum, so these sums are planning numbers.

**Price.** There is no separate charge for the PDF format. Standard API pricing applies to these tokens, with no additional PDF fees.

**A figure for the actual file.** Per-page ranges describe PDFs in general. To estimate the cost of this particular report, the developer can use Claude's token counting feature on it.